**We depend on a vendor portal that probably has no integration. Can Claude Duet still work with it?**

It has a route for that. Claude Duet, Anthropic's proactive agent for work, connects to business tools through over 15,000 connectors and plugins in the Claude Marketplace. When a site has no connector, Claude Duet can use its own remote browser instead. Two further options are yours to switch on: you can opt into computer use on the Mac, or you can give Claude Duet read-only access to files you pick.